Priyanka's instructions for an agent that works with her company's invoicing API have grown to 900 lines. Most of that length is a table of endpoints and field descriptions that any single request barely touches, yet she can't delete it because the agent sometimes needs it.

For an Agent Skill like hers, the Agent Skills specification recommends that the main instruction file, `SKILL.md`, stay under 500 lines and 5,000 tokens. That file should carry only the core instructions the agent needs every time it runs. Her endpoint table is a legitimate need for more content, so she keeps it but relocates it: detailed reference material goes into separate files in `references/` or a similar directory. After the move, `SKILL.md` holds the workflow, says when to read the table, and fits within both recommended limits.